**Q: All our traffic runs through the Default Workspace. Can I enable EFS there and exempt our internal prototyping calls?**

Neither half of that plan works. Enterprise Frontier Safeguards (EFS, in beta) isn't available for the Default Workspace at all, so on Claude Platform on AWS you need a different workspace for it.

Exemptions aren't possible inside a workspace either. Once EFS is on, it covers each request sent to that workspace, whichever model the request targets. The workspace is the boundary, so you split traffic by using more than one of them. Send the requests that should have EFS to a workspace where it is turned on, and keep the prototyping calls in a separate workspace where it is off.